To keep request metadata tidy, a theater ticketing assistant lowercases every HTTP header name with a small utility before handing it to the Claude API client. The fear was that `X-Venue` set in one place and `x-venue` set in another would both be sent.

With the `anthropic` Python SDK 1.x, the SDK does this matching itself. It merges headers case-insensitively across four sources: `default_headers`, `extra_headers`, `with_options(default_headers=...)` and `ANTHROPIC_CUSTOM_HEADERS`. A later entry replaces an earlier one with the same name, whatever the casing:

```python
# client was created with default_headers={"X-Venue": "main-hall"}
studio = client.with_options(default_headers={"x-venue": "studio"})
```

Requests from `studio` carry the value `studio` only. Removal follows the same rule: `omit` drops a header even when its name is spelled with different capitals. The lowercasing utility is no longer needed for this purpose.